**What the figures mean in Claude for Government tenant analytics**

Tenant administrators in Claude for Government read usage across their organizations on the **Analytics** page of the tenant admin portal, a beta feature. Each figure has its own scope.

*Spend and volume.* Usage runs on two kinds of tiers, Anthropic-managed and self-managed. Requests and tokens count usage on both. Estimated spend counts only usage on self-managed tiers, and it is calculated before any discount in the agreement. The amount is an estimate and should not be presented as the invoice. An organization whose requests all ran on Anthropic-managed tiers therefore has requests and tokens that add nothing to estimated spend.

*People.* Two counts describe users. **Active users** are those whom Claude answered at least once in the date range. **Members with usage** are those with any usage in the range, and opening Claude Desktop qualifies. Someone who launched Claude Desktop but never received an answer from Claude in the range is a member with usage and not an active user.

*Organizations.* Deactivating an organization doesn't remove it from the report. It is listed alongside the others, and its usage is included in the totals. The billing account shown for an organization is the one that it uses today, which matters when reading a range that lies months in the past.

*Time.* Today's usage is included, with a lag of one to two hours. Figures can still rise later, so loading the same days again may give higher numbers. For that reason, administrators should keep the CSV files that a report was built from.